**Haiku 5.5 output speed**

Haiku 5.5 was the fastest writer in the lineup in the Claude Cookbook's latency optimization measurements published November 2, 2026. It produced 581 output tokens per second on the Claude API, compared with 236 for Sonnet 5.5 and 153 for Opus 5.5. All three models ran at medium effort, with adaptive thinking and standard speed. Latency shifts with service conditions, so these rates may not replicate, and a higher token rate did not always mean a shorter task.